**Q: Our team writes in several languages, and we usually pass slide decks around as PowerPoint files. A colleague told me the Gamma plugin covers both of those from inside Claude. Did she get that right?**

Yes, going by Gamma's listing in the Claude marketplace. Gamma, a plugin for creating presentations, documents, social media posts and websites with AI, is described there as working in 60+ languages. The listing gives two export formats: PDF and PPTX, the PowerPoint file format. It also says that you can control the tone and the level of detail of what Gamma produces. According to the listing, all of this happens without leaving your workflow in Claude.